Logs are among the data that Anthropic can view once an Azure subscription's linking setup has run, along with the subscription's settings and resources. That visibility comes from the Reader role on the subscription. For a Google Cloud project, Anthropic can read the IAM policy and basic project details on a read-only basis. Both grants are the verification access that the Verification Portal's setup provides.